**Q: A colleague told me the Adobe CJA plugin for Claude has upsert tools for audiences and projects too, not just segments. True?**

Your colleague is right. On its Claude marketplace listing, the Adobe Customer Journey Analytics (CJA) plugin shows four tools with the `upsert_` prefix: `upsert_Segment`, `upsert_CalculatedMetric`, `upsert_Audience` and `upsert_Project`. Segments, calculated metrics, audiences and projects are therefore the four component types named in that group. None of the plugin's 24 listed tools is an upsert tool for dimensions, data views or date ranges.